**When to split an agent's memory in Claude Managed Agents**

Consider a product in which every team uses one agent configuration but needs its own notes, while all teams consult common conventions that sessions shouldn't edit. A division per end user or per project works similarly. Timing is another reason to split: some content should last beyond any one session, and some should be archived on a separate schedule. Whenever ownership or access rules differ like this, Claude Managed Agents lets you attach several memory stores (beta, persistent document collections) to the session, for example a shared read-only reference store beside a read-write one.